**An app builder for internal tools, workflows and databases**

"Build internal tools, workflows and databases all in one platform" is the tagline on one listing in the Claude marketplace. The product behind it is described as taking a user's data and turning it into three kinds of things: apps, portals and automations. That product is Softr, which its own listing calls an AI app builder.